# `deletion_protection` compared with `prevent_destroy`

Terraform users often guard resources with `lifecycle { prevent_destroy = true }`. The Anthropic Terraform provider adds its own guard, the `deletion_protection` argument, on types such as `anthropic_workspace`, `anthropic_skill`, `anthropic_federation_rule` and `anthropic_service_account`. A type's Terraform Registry page shows whether it has the argument.

You don't have to opt in. The argument defaults to `true`, and that covers imported resources and resources left by an earlier provider build. As long as it's on, an attempt to destroy or replace the resource ends in an error.

The important difference is where the setting is read from. The provider takes `deletion_protection` from Terraform state. Delete the resource block, and the protection still holds, which is not true of `prevent_destroy`.

| Action on a protected resource | Result |
| --- | --- |
| `terraform destroy` | The plan fails, and nothing is destroyed. |
| Deleting the resource block | The plan fails, and nothing is destroyed. |
| A configuration change that replaces the resource | The plan fails. |
| `-replace`, `replace_triggered_by` or a tainted resource | The plan can run without errors, and the apply fails. |

The last row carries a risk. Terraform doesn't inform the provider that it is forcing a replacement, so the error can come late, and resources that depend on the protected one can be destroyed before the apply stops.

Reading from state also sets the order of work for an intentional removal. Turning protection off and destroying the resource can't share one apply. First apply this alone:

```hcl
resource "anthropic_skill" "old_reports" {
  # other arguments omitted
  deletion_protection = false
}
```

A later apply can then destroy or replace the skill. Destroying an `anthropic_skill` deletes all of its versions.